Omar is a data engineer at a bank, designing a database table to hold the access groups from his company's Claude Enterprise tenant. He needs column names before the first import runs.

A sample 200 response from the Claude API's List RBAC Groups endpoint gives him the shape. The endpoint is `GET /v1/organizations/rbac_groups`, a beta organization endpoint open to Claude Enterprise organizations only. One RBAC Group in the `data` array looks like this:

```json
{
  "id": "rbac_group_012rppKaSVsmTo6NqRDXQXNF",
  "created_at": "2024-10-30T23:58:27.427722Z",
  "name": "Engineering",
  "role_ids": [
    "rbac_role_016J8xVtKpDq3Wy9ZmN2hR4s"
  ],
  "source_type": "direct",
  "type": "rbac_group",
  "updated_at": "2024-10-30T23:58:27.427722Z"
}
```

Seven fields appear here. `id` identifies the group and `name` labels it. `created_at` and `updated_at` hold timestamps, `role_ids` holds role IDs, `source_type` shows `"direct"` in this sample, and `type` reads `"rbac_group"`.